A real-estate listings team has a signing key mounted on its agent server and its public keys online. The remaining job is telling the server who may receive signed tokens, since only the company's own gateway should get them.

On a self-hosted Claude Managed Agents server, agent identity is configured in the settings file. List the hostname of the receiver (the MCP server or gateway that checks tokens) in `mcp.allowed_hostnames`, and add this section:

```yaml
agent_identity:
  issuer: https://agents.example.com
  key_file: /run/cma-server/agent-identity/signing-key.pem
  direct:
    audiences:
      - audience: https://mcp-gateway.example.com
        urls:
          - https://mcp-gateway.example.com
```

`issuer` is the URL where the public keys are published. Each `audience` names one receiver as an `https://` URL, and its `urls` are the URL prefixes of the MCP servers that can receive a token for that audience.